**Q: My MCP app widget draws fine, but the buttons are dead. I wired them up with `onclick="..."` in the HTML, and I suspect that's the problem. Am I right?**

You are. The `build-mcp-app` skill in the `mcp-server-dev` plugin lists this symptom, a widget that renders but whose JS doesn't run, and traces it to inline event handlers being blocked in the widget's iframe. Attach handlers with `addEventListener` and never use `onclick="..."` in HTML. A related limit comes from the script-src restriction in the iframe's Content-Security-Policy: `eval` and `new Function` produce errors. Avoid both, and use `JSON.parse` for data, as in `JSON.parse(content[0].text)` when reading a tool result.